# Review notes: a shell script that gates on ant auth status

This bash script, meant for a developer's own machine, lists models in a second workspace with the `ant` CLI:

```bash
ant auth login --profile other-ws
if ant auth status; then
  ant models list
fi
```

**Comment 1: the `if` tests the wrong thing.** `ant auth status` reports status; it does not perform a health check, and scripts shouldn't depend on its exit status. Its value is diagnostic. It prints the credential source the CLI selected (API key environment variable, OAuth sign-in, federation, Google Cloud, or profile), the active profile, the workspace the active token is scoped to, and configuration paths such as `~/.config/anthropic`, `configs/default.json` and `credentials/default.json`. A person reads the `(active)` rows to learn which credential source and workspace won.

**Comment 2: the sign-in has a lasting side effect.** A profile is a named stored sign-in, and signing in with `--profile other-ws` makes `other-ws` the active profile. After the script exits, commands that name no profile keep using it. Do the sign-in once, by hand, and then restore the day-to-day profile:

```bash
ant auth login --profile other-ws
ant profile activate default
ant auth status
```

The last line confirms which profile and workspace are now active.

**Comment 3: select the profile per command.** The script then shrinks to a single line that uses `other-ws` for that call, while later commands still use `default`:

```bash
ant --profile other-ws models list
```

`ANTHROPIC_PROFILE=other-ws ant models list` is the other per-command form, with the caveat that an `ANTHROPIC_API_KEY` or `ANTHROPIC_AUTH_TOKEN` in the environment takes precedence over a profile named that way.